An in-house IP lawyer at a cosmetics company wonders how a drafting tool could know that her company prefers gentle first letters and that the general counsel must approve anything threatening. The cease-desist skill in the ip-legal plugin, part of Anthropic's claude-for-legal GitHub repository, gets this from the practice profile, which the plugin's cold-start interview writes. The skill loads it from:

```
~/.claude/plugins/config/claude-for-legal/ip-legal/CLAUDE.md
```

It reads four headings. `## Enforcement posture` holds the posture, the cease-and-desist (C&D) triggers, soft-letter criteria, approval matrix and automatic escalations. `## IP practice profile` gives the practice area mix, registered jurisdictions and outside counsel roster. `## Outputs` covers the work-product header and role. `## Who's using this` says whether the user is a lawyer or a non-lawyer. Her preferences on tone and approval belong under `## Enforcement posture`.